**Q: Just installed the Claude Code extension in VS Code on my Linux machine and I get "The Claude Code program for this computer, the Linux (linux-x64) build, could not be found." What is it looking for?**

It's looking for its own bundled copy of Claude Code. The VS Code extension carries a Claude Code program inside it, and this error means it searched for one built for your computer and found none. The build named in the message, `linux-x64` in your case, is the one your computer needs.

Inside a conversation, the same error can be worded differently:

```text
Claude Code couldn’t start. The program for this computer, the Linux (linux-x64) build, couldn’t be found. Try reinstalling the extension.
```

Both wordings describe one problem: a missing bundled build for your platform.